A tail-risk radar named Black Swan, daily briefings from The Prophet, and Polymarket's crypto price markets are among the things a user can ask Claude about at the market level. So are positions assembled from many smaller fills, and event rankings based either on large-trade (whale) volume or on buys that received a high trade score, an algorithmic estimate that is not financial advice. All of these fall under Markets in the Polywhaler plugin for Claude.